A used-bookshop recommendation bot has long relied on an in-house routine. Every so often it asks Claude for a recap, discards the whole chat and sends the recap as a fresh message. A new hire wonders whether it should be ripped out.

It can stay. Running your own summarizer is the do-it-yourself alternative to compaction in the Claude API, and it is the right choice when you already run one and it replaces the whole history with the summary. The developer decides the timing and writes the summarization call, its prompt and the history rewrite. The summary goes back as a message of the developer's own, with no beta header or parameter.

The weak spot appears if the bot starts keeping recent turns. On models with preserved thinking, their thinking fails the prefix check. Compaction on demand, in beta, can keep it under specific conditions.